**Claude Tag: replies without an @-mention**

Claude Tag does not need to be tagged before it answers. It replies without an @-mention in one-to-one DMs and in any thread it is already part of, unless that thread has been quieted. It also replies to channel and group DM messages that it judges warrant a reply. In a channel, Claude reads the messages and answers some of them on its own, so writing `@Claude` is the way to guarantee a reply rather than a requirement for getting one.